A managing editor at a small biomedical journal is arguing for an extra screening step before acceptance. Her board asks how often made-up references actually appear in papers, and she needs a figure with an attribution.

The Claude marketplace listing for Scholar Sidekick, an MCP citation plugin, reports one. According to the listing, Topaz et al. (Lancet 2026) found that 1 in 277 biomedical papers in early 2026 contained at least one fabricated reference. The figure counts papers rather than individual references, and it applies to biomedical papers in early 2026.

The listing gives the number in describing `verifyCitation`, the plugin's tool that cross-checks a cited title against the resolved record at the cited identifier. The tool is meant to detect the AI-driven fabrication pattern that Topaz et al. documented.